The `exp` claim on a Claude Tag identity token, the signed JWT presented through Federated agent access, marks expiry 10 minutes after issuance, but it should not be read as an exact cutoff. It is the earliest moment at which the token may stop working, because cloud providers apply their own grace. When checking `exp`, a verifier should allow up to 60 seconds of clock skew.